Before letting Claude respond to alerts overnight, a platform administrator asks what stops it from touching production, and how she will see afterwards what happened. Her first draft was a paragraph of instructions asking the agent to be careful.

The autonomous monitoring loop in Stage 6 (Maintain) of the AI-native SDLC playbook puts the limits in configuration. Response tiers, which set what happens as a metric moves more standard deviations (σ) from its mean, are enforced from version-controlled config, while permissions and managed settings deny the agent production access. The playbook's `bands.yaml` example defines them:

```yaml
metric: ci_test_failure_rate
baseline: rolling_30d
rules: western_electric
tiers:
  1sigma: { action: log }
  2sigma: { action: diagnose,
            tools: "Read,Grep,Bash(gh run view *)" }
  3sigma: { action: propose,
            routes: [pull_request, runbook:rollback-deploy] }
```

For the record she wants, invocations, findings and triage decisions are all logged with a timestamp.